**Worked Example: Four Requests to Claude with the Granola Plugin**

Granola's listing in the Claude Marketplace suggests four prompts for its plugin, which gives Claude a user's meeting notes, AI summaries and transcripts. Each prompt illustrates a different use.

The first is "What did we decide about pricing in last week's meeting?" It names a subject and a time, which match two of the ways that the plugin can search: by topic and by date. Searching by person or by company is also possible.

Next comes "Where do things stand with Acme across all our calls?" This request is about one company and spans many meetings. The listing says that users can ask questions across their meetings and that Claude finds the answer, citing the meetings it came from. Full meeting history requires a Granola Business or Enterprise plan.

A third prompt asks for writing instead of an answer: "Draft a follow-up email from today's call with Acme." A user who wants the precise words spoken on a call can also have exact quotes pulled from transcripts, and transcripts carry the same Business or Enterprise requirement.

The last is "What was on the roadmap slide in Tuesday's planning meeting?" Here the content is visual. Claude can see slides, charts and designs shared in meetings when Granola's Snapshots feature is turned on.